`clear_at_least` is an optional parameter of `clear_tool_uses_20250919`, the tool result clearing strategy in the Claude API's beta context editing feature. It sets a minimum number of tokens to clear each time. The parameter matters because clearing tool results invalidates cached prompt prefixes, so a clearing should be large enough to justify that loss. This Python SDK argument to `client.beta.messages.create` sets the minimum at 5,000 input tokens:

```python
context_management={
    "edits": [
        {
            "type": "clear_tool_uses_20250919",
            "clear_at_least": {"type": "input_tokens", "value": 5000},
        }
    ]
}
```